Appearing in a session's file listing does not guarantee that a file can be downloaded in Claude Managed Agents (beta). A Go export job that panics on every error would stop at the first such file, because the download request comes back as a 400. The Anthropic Go SDK marks these files in the listing itself, so the job can pass over them without sending the failing request. The marker is the `Downloadable` field, false on the files to skip:

```go
f := files.Current() // inside for files.Next() { ... }
if !f.Downloadable {
    continue
}
```